**My follow-up request was rejected after Claude sent three browser calls**

*I ran all three, but only the last one produced anything interesting, so I returned just that result. What did I get wrong?*

You left two calls unanswered. When your application handles calls from the Claude API's browser toolset (`browser_toolset_20260801`) itself, every call must be answered, or the next request is rejected. Run the calls in the order they appear, then put one `tool_result` block per call in the next `user` message. Each of those results also has to echo the toolset marker from the call:

```json
"toolset_name": "browser"
```

For your turn, that means three `tool_result` blocks in one `user` message, all three carrying the marker, however dull the first two outcomes were.